**A small request, a large diff from Claude Opus 4.5 or 4.6**

You ask for a single function and receive additional files, an abstraction the job didn't need, and flexibility you never mentioned. With Claude Opus 4.5 and Claude Opus 4.6, that outcome matches a known inclination. Developers who notice it should write explicit instructions into the prompt that hold solutions to the minimum. Anthropic's name for the pattern is overeagerness, the tendency of these two models to overengineer.